**How do I build the Claude button in a native app with no HTML?**

*We're shipping mobile and desktop apps. Is the button web-only, or can I recreate it with native controls?*

You can build it natively. For Claude Platform OAuth (beta), Anthropic provides `claude-logo.svg` for buttons made without HTML. Give your button the same colors and sizes as the web version: for example, a `#D97757` logo of 20 by 20 pixels on a 40-pixel-high button with 14-pixel text. To resize, scale the dimensions together with the font size, leaving the border and focus outline fixed.

Also hide the logo from screen readers. The label, such as "Sign in with Claude", already names the button. Anthropic's HTML version does this with `aria-hidden="true"` on the SVG, and your native button should achieve the same effect.